**`base_model_ref` on an adapted model**

`base_model_ref` is the field in the claude-for-manufacturing plugin's geometry estimate that names the prior model an adapted model was made from. If `origin` is `adapted_from_prior` and `base_model_ref` is null, `quote-build` blocks rung 3 of its hours ladder for that line. The contract's reason: "An adapted model that does not say what it was adapted from cannot be checked." A filled-in reference looks like this:

```yaml
model:
  origin: adapted_from_prior
  base_model_ref: "fusion://Fairview/parts/PN-4402-A v7 (version read again after the run: v7)"
```